**Q: One cell in my matrix is blank because we never tested that option. Will trade-study-report count it as zero or estimate something?**

Neither. Step 1 of the trade-study-report skill in Claude for Manufacturing loads the matrix and validates two things: that the weights sum to 100, and that every option is scored against every criterion. When a score is missing, the skill reports the gap instead of imputing a value. In its words, "An unscored cell is a finding, not a zero," and filling the cell in with a guess is exactly the failure the step exists to prevent. Your blank cell should therefore be reported back to you as a gap.